Both the proof for a root cause and the dead ends of an investigation are recorded in the findings file from which a postmortem is built in Anthropic's "Ship Your First Managed Agent" workshop. Each supporting fact gets its own line and must carry a number or timestamp proving it; those lines go in `evidence`. Suspects that were examined and cleared go in `ruled_out`, each with an explanation of why. The two fields are defined by the JSON template in the `incident-triage-runbook` skill of the anthropics/cwc-workshops repository:

```json
"ruled_out": ["what you checked that turned out not to be the cause, and why"]
```